**Port checklist: moving a Claude streaming service from the Java SDK to the Go SDK**

Both SDKs offer the beta client-side refusal fallback, which retries a Create a Message call in the beta namespace on the next model in your list when the response has `stop_reason: "refusal"`. Java calls it `BetaRefusalFallbackInterceptor`, and Go calls it `betafallback.BetaRefusalFallbackMiddleware()`. Check five points before you ship.

1. **Early refusals with no credit token.** The credit token is a value that a refusal can carry and that the middleware sends with the retry. If a stream is refused before any output and has no token, Java (like TypeScript, C#, and Ruby) hands you the refusal. Go (like Python and PHP) retries it.
2. **Entry fields.** Java's streaming retries use only `model` and `speed` from a fallback entry. Go applies every field, so review any setting that was dormant in your entries.
3. **History cleanup.** Nothing changes here. In a turn with a `fallback` block, Java, Go, and C# all strip what precedes the last such block: thinking blocks, `connector_text`, all `tool_use` blocks, and any `server_tool_use` that lacks a result.
4. **A forgotten state.** `BetaFallbackState` remembers which entry took over. Without it, each request begins at the model you requested. Java logs one warning about that, but Go is the only SDK that logs nothing, so verify that you pass `betafallback.WithBetaFallbackState(state)`.
5. **Saved positions.** The state is in memory only. Java exposes the position as `index()`, and Go uses `Index()` and `SetIndex()`. If the port shortens the fallback list, remember that the index is a position, and a state used with a shorter list raises an error.